**Q: How do I get a US Data Zone Standard deployment of Claude in Foundry? I don't see a deployment type with that exact name to pick.**

You get it through the **Region scope** setting when you configure the Claude deployment in Microsoft Foundry. Region scope has two values, **Global** and **Data Zone**. Selecting **Data Zone** creates a US Data Zone Standard deployment, which keeps inference within the United States. The condition is hosting: Data Zone is an option only if the deployment is hosted on Azure. A deployment hosted on Anthropic uses **Global**, and that includes Claude Opus 5.6, which is hosted on Anthropic only. The hosting option itself comes from the deployment's **Model version** setting.